**I just wired up a `headersHelper` on a plugin in our Claude Code marketplace and I'd like to try it before I tell the team. What's the easiest test?**

Install the plugin from your shell, using the entry's `name` and the marketplace's `name`:

```
claude plugin install my-plugin@your-marketplace
```

Claude Code displays the `headersHelper` command, which prints the HTTP headers for the download, along with the archive URL. It downloads the zip only after you accept, so you can confirm both values first. If the command exits non-zero, runs past 10 seconds, or prints anything other than a JSON object of string values, the download doesn't happen. `headersHelper` requires Claude Code v2.1.238 or later, and the entry needs `"strict": false`.